A backend engineer at a marketplace has written a few Python functions that query MongoDB Atlas. He wants an agent to be able to ask for their results, but he cannot picture how an agent running on Anthropic's side would call code on his machine.

Custom tools in Claude Managed Agents make that round-trip. In the Claude Cookbook's MongoDB Atlas example, each tool is declared as a `type: "custom"` tool, and a call proceeds in three steps. First, the agent calls the tool and the session pauses. Next, the host application, which in the example is the notebook, runs the matching handler with `pymongo`. Finally, the host sends the JSON result back. The agent never touches the database or the connection string. The example coerces BSON values such as `ObjectId` and `datetime` into JSON-safe types with its `_jsonable` helper, which the engineer's own handlers could reuse.